`CreateAccountTelemetryDestination`, `UpdateAccountTelemetryDestination`, `DeleteAccountTelemetryDestination`, `TestAccountTelemetryDestination`, `AddTelemetryDestinationWorkspace` and `RemoveTelemetryDestinationWorkspace` are the six IAM actions for write routes under `/v1/organizations/telemetry_destinations` on Claude Platform on AWS. The first four are account-scoped and use `Resource: "*"`. The last two apply to the workspace in the route, and only on a destination whose **Workspaces** option is **Selected**. A deny on `aws-external-anthropic:Create*`, `Update*` or `Delete*` leaves adding and removing workspaces allowed, so a complete write block names all six.